**How to get started with the OpenSTAAD MCP Server**

These steps cover what has to be in place before Claude can work with Bentley STAAD.Pro through the OpenSTAAD MCP Server, a plugin from Bentley Systems Inc. that reaches STAAD.Pro via the OpenSTAAD API.

1. **Install STAAD.Pro on your machine.** The server requires a local installation. If you do not have STAAD.Pro yet, download it from Bentley at www.bentley.com/software/staad.

2. **Start STAAD.Pro.** Installation alone does not meet the requirement, because STAAD.Pro must also be running.

3. **Read the terms.** Your use of this connector is subject to the Bentley Systems Terms of Use, published at www.bentley.com/legal/web-properties-terms-of-use.

4. **Add the plugin.** Open the OpenSTAAD MCP Server listing in the Claude marketplace, at claude.com/marketplace/plugins/openstaad-mcp-server, confirm that it is shown as made by Bentley Systems Inc., and choose "Add to Claude".

5. **Learn the tool names.** The server exposes five tools:

```
discover_api
read_skills
list_instances
execute_code
get_status
```

Two conditions from these steps continue to apply after setup. STAAD.Pro has to be both installed locally and running for the server's requirement to be met, and the Bentley Systems Terms of Use govern your use of the connector.